**What is Smartling, the thing with a plugin in the Claude marketplace?**

Smartling is a translation management platform that runs in the cloud. According to its listing in the Claude plugin marketplace, global brands use it to translate their content and to manage the localized versions of that content at scale. The marketplace entry is an MCP server, which connects an AI assistant to the platform's translation and localization tools. The statement about global brands is the listing's own description of the company's customers.